**The `role: "system"` message that carries tool changes**

In a run of the Anthropic TypeScript SDK's beta tool runner, one `role: "system"` message placed directly after a turn's tool results holds all the tool changes made during that message's handling, in call order. If the changes were made before iteration began, they come after the initial messages. A `pause_turn` delays them: the paused turn returns unaltered, and the following request delivers them. Anything pending at the end of the run is never delivered. These rules govern `BetaToolRunner.addTools()` and `removeTools()` under the `inline-tools-2026-09-15` beta.